A developer building a tutoring app for a language school wants to add a new entry about a student's progress to a store he already has, and he is unsure which request to send. In the Memories (Amazon Bedrock) beta API on the Claude platform, the operation is called Create a Memory, and it is a POST request:

```
POST /anthropic/v1/memory_stores/{memory_store_id}/memories
```

He replaces `{memory_store_id}` with the ID of the memory store that should hold the new memory. The path stops at `/memories` and has no `{memory_id}` segment. That detail matters, since the same API also accepts POST on the longer path ending in `/{memory_id}`, and that request is a different operation, Update a Memory. For a new memory, he sends POST to the shorter path.